**Staying on the old task system after Claude Code 2.1.16**

Dependency tracking was among the capabilities of the new task management system that Claude Code introduced in version 2.1.16, released January 22, 2026. Users who wanted the previous system for a while longer got an opt-out in version 2.1.19 on January 23, 2026. The opt-out was described as temporary, and it took the form of an environment variable given the value `false`: `CLAUDE_CODE_ENABLE_TASKS`.